**Q: If one of my designed binders has a higher ipTM than another, it should bind more tightly, right?**

That inference isn't supported. The thresholds reference of Anthropic's binder-gauntlet skill treats ipTM (written i_pTM in BindCraft), an interface confidence score, as a binary binder/non-binder predictor. Citing the BindCraft paper (Pacesa et al., Nature 2025), it quotes that the score "does not correlate with the interaction affinity". The organisers of the Adaptyv EGFR competition saw the same in their round-2 analysis: no ranking metric, whether ipTM, iPAE or ESM2 pseudo-log-likelihood, correlated significantly with measured KD, the dissociation constant. The reference therefore describes these confidence filters as pass/fail enrichers, not affinity predictors.